Fast mode buys a shorter Claude API wait by costing more. It acts on one term of the approximate task-time equation:

> task time = calls × time to first token + output tokens ÷ output speed + everything else

The term is output tokens ÷ output speed, and producing fewer output tokens moves it too, with no added cost. As with any paid lever, weigh the cost against the gain and consider the no-added-cost changes on the same term. "No added cost" refers to dollars; such a change can still alter answers until an eval shows otherwise.